**@Claude ignores us in one channel. That channel has a guest in it. Bug?**

Probably not. Claude Tag (the beta Slack integration for Team and Enterprise plans) has a setting named **Allow Claude to respond to guests** that applies to any channel with Slack guests in it. Its default value is **Restrict**, and Restrict shuts Claude out of those channels completely. So unless someone has changed it, a channel with a guest gets no replies from Claude. If you want Claude to answer there, the other two choices are **Channel only**, which limits Claude to channel-only access while a guest is present, and **Allow**, which uses the full access configured for Claude.